An HTTP 302 is the right answer when a browser reports a click on your Claude sign-in button. The redirect moves the user off your site to a page hosted by `auth.claude.com`, where they log in with Claude and decide whether to approve your application. In Sign in with Claude (Claude Platform, currently in beta), that destination is called the authorization endpoint, and its URL is `https://auth.claude.com/oauth/authorize`.